On her first day at a new job, Nadia tries to set up Claude Code and learns that her company doesn't let employees create API keys. She has an Anthropic Console account and wonders how she is supposed to sign in.

Claude Code 2.1.243 added a keyless sign-in for this situation. Nadia runs `/login`, picks Anthropic Console, and chooses "Sign in with your Console account". That option is marked as recommended.

Creating an API key remains available in the same place; the new option sits alongside it rather than replacing it. The point of the addition is that organizations that don't allow API keys can still sign in, and Nadia can get into Claude Code with her Console account and no key.